**I'm fairly new to Anthropic's Compliance API. I fetched a remote Cowork session's messages and one of the user's `text` blocks is empty, with `added_as_context: true` on it. Is something broken?**

Nothing is broken; that content is withheld. Claude's apps add notes for the assistant to a user's message without showing them to the user. The remote session messages endpoint, `GET /v1/compliance/apps/sessions/remote/{claude_remote_session_id}/messages`, holds back some of those notes. When it does, the `text` block comes back empty and carries `added_as_context: true`. The withholding applies only to some of these notes: other added text is returned in full in the transcript of the remote session, which is a Cowork session running in an Anthropic-managed cloud environment.